A workspace ID is part of the client setup when you use Claude Platform on AWS from the Anthropic Python SDK. It can be given in code as the constructor argument `workspace_id`, or outside the code through `ANTHROPIC_AWS_WORKSPACE_ID`, an environment variable. The class that takes it is `AnthropicAWS`, a beta client that is separate from the SDK's two Amazon Bedrock clients. Run `pip install "anthropic[aws]"` for its dependencies.

```python
from anthropic import AnthropicAWS

client = AnthropicAWS(workspace_id="your-workspace-id")
```